A help-desk vendor has rolled back, and its saved record shows a ticket-tool credential that no longer exists. The target release of self-hosted Claude Managed Agents has workload authorization grants (beta), which get each agent an OAuth access token. The operator sets `agent_identity.wag` and replaces each missing or changed `wag` credential by the normal access steps: declare the MCP server on the agent, have the authorization server allow the agent, add the credential to a vault, and check the response.

```bash
ant beta:vaults:credentials create \
  --vault-id vlt_011CZkZDLs7fYzm3hXhGLUvx \
  --display-name Tickets \
  --beta managed-agents-2026-04-01,self-hosted-2026-12-01 \
  --auth '{type: wag, mcp_server_url: "https://mcp.example.com/tickets", scope: "tickets:read"}'
```

In this `ant` CLI command, `auth` goes in the `--auth` flag because some `ant` releases silently drop `scope` from standard input. The grant-related hosts return to the `mcp` lists only after the replacements and any post-restore cleanup.